**Q: I'm new to the Claude API. My replies spend several paragraphs walking through the problem before they reach the answer, and users sit waiting. Is there a simple prompt fix?**

Yes: tell the model what shape the output should take, and ideally include an example of a finished answer in the prompt. Given a specified shape, the model stops narrating its way to the answer. That saves real time, because Claude generates output tokens one after another and each token of narration adds to the wait. Describe the format you want, show one sample of it, then time the change on your own workload and check on your eval (your scored set of test tasks) that answers still contain what the task needs.